Hiro manages staff development at a hotel chain. He wants to know who finished their AI courses, who scored highest on the quizzes, and which questions people put to Claude, so that he can plan a follow-up workshop. So far he has collected screenshots by email.

Org reports in Claude Academy, the organization-level view of members' learning, replaces part of that effort. The report and its CSV download show which courses members enrolled in, their status, their email address or Claude account ID, and the dates they enrolled, finished, and earned a badge.

The rest of Hiro's list isn't there. Org reports don't show what members asked Claude, and they don't include quiz scores, attempts, or time spent. He can use the report to confirm completions and badges, and ask staff directly about the topics they found hard.